**People on the custom role I just made get asked to confirm every connector call, but people on our older roles don't. Bug?**

That is the intended default. On Claude Enterprise, custom roles control connectors per group, and the starting point depends on when the role was made. Roles that were already in place were set to "Always allow" on every connector, and nothing changes for them until you narrow the role. A role you create now begins at "Needs approval," meaning members confirm each call. Check each role's Connectors tab. Users on a built-in role are a separate case: they see every connector enabled org-wide, subject to your organization's tool policies for each connector.